**I figured a new chat message would just override whatever tool calls are pending in Claude Managed Agents. My session shows `requires_action`. Can I message it anyway?**

Generally not. In Claude Managed Agents (beta), `idle` with the stop reason `requires_action` means no thread is working and a thread is waiting on your client. In that state a `user.message` returns 400. The waiting calls have to be answered first, including calls from the threads of a workflow run (a background program the agent wrote to run many agents), which can still be waiting after an interrupt. If you no longer want a call, deny its confirmation, or, for an allowed custom tool call, send a result with `is_error` set to `true`. There is one exception: a session with async tools can accept the message.